By default, growth-pulse, a skill in Anthropic's Small Business plugin, delivers a visual artifact: an HTML page in the house style. Each of its five views (channel trend, funnel conversion, campaign return, product performance, customer sentiment) gets a panel. Revenue trend, cost per lead and win rate appear as stat tiles with their comparison as the context line. Campaign return and product performance are tables with tabular-nums spend and revenue columns. Status shows as a pill: good, warn, critical, or n/a in plain text. Three ranked actions close the page in their own panel. A "Best for skill" preference also produces this artifact.